# Worked Example: `state` and PKCE in a Zoom OAuth Flow

The Zoom plugin is a partner-built Claude plugin in Anthropic's knowledge-work-plugins GitHub repository. Its OAuth guide recommends using the `state` parameter and PKCE together for maximum security. The two cover different threats: `state` is a random value that protects against Cross-Site Request Forgery (CSRF), while PKCE uses a `code_verifier` and `code_challenge` pair to protect against interception of the authorization code.

**Starting the flow.** The guide's `/auth` route creates both secrets, keeps `state` and the verifier in the session, and sends the user to Zoom:

```javascript
app.get('/auth', (req, res) => {
  const state = crypto.randomBytes(16).toString('hex');
  req.session.oauthState = state;

  const { code_verifier, code_challenge } = generatePKCE();
  req.session.pkceVerifier = code_verifier;

  const authURL = new URL('https://zoom.us/oauth/authorize');
  authURL.searchParams.set('response_type', 'code');
  authURL.searchParams.set('client_id', CLIENT_ID);
  authURL.searchParams.set('redirect_uri', REDIRECT_URI);
  authURL.searchParams.set('state', state);
  authURL.searchParams.set('code_challenge', code_challenge);
  authURL.searchParams.set('code_challenge_method', 'S256');

  res.redirect(authURL.toString());
});
```

Six query parameters go to `https://zoom.us/oauth/authorize`. The challenge is among them, labeled with the method `S256`, but the verifier stays behind in `req.session.pkceVerifier`.

**Finishing the flow.** The `/callback` route works in three stages:

```javascript
app.get('/callback', async (req, res) => {
  const { code, state } = req.query;

  if (state !== req.session.oauthState) {
    return res.status(403).send('CSRF detected');
  }

  const code_verifier = req.session.pkceVerifier;
  const tokens = await exchangeCode(code, code_verifier);

  delete req.session.oauthState;
  delete req.session.pkceVerifier;
});
```

A mismatched `state` ends the request with HTTP 403 before any token exchange happens. When the values agree, the authorization code and the stored verifier are exchanged together for tokens, and both session entries are then removed.